Looking at raw responses from Claude Opus 5.5, the builder of a car-diagnostics helper sees two thinking blocks between tool calls, one empty and one reading "Checking the battery log next". Other responses differ, and the parser expects a fixed layout.

Two related features are involved. Interleaved thinking is Claude's reasoning between tool calls. Progress updates are short notes for the person watching and are not reasoning. One response can contain interleaved thinking, progress updates, or both. With `thinking.display` set to `"updates"`, updates have text and reasoning blocks stay empty, so Python SDK code can test for text:

```python
for block in response.content:
    if block.type == "thinking" and block.thinking:
        print(f"Update: {block.thinking}")
```

This display value is a Messages API beta that needs `thinking-display-updates-2026-08-18` on each request. An app that wants reasoning on screen too shows a summary of the thinking.